**Once developers sign in to our organization from Claude Code, can they still pick any model and use their own cloud credentials?**

That depends on two fields on the **Connection** page of the Enterprise Admin Console. The **Model list** limits the choice of model: developers can pick only the models on your list. **Credential kind** affects the credentials: if Claude Desktop signs users in to Google Cloud or Microsoft Foundry, Claude Code requires the same sign-in in place of the developer's own cloud credentials. Whether that requirement applies depends on the Claude Code version and on your sign-in flow. In-app Google, Workforce Identity, and Entra ID sign-in need a version later than 2.1.336, so prepare the in-app sign-in before developers update.